When the materiality thresholds saved in `~/.claude/plugins/config/claude-for-legal/corporate-legal/CLAUDE.md` disagree with a purchase agreement's definition of "Material Contract", the agreement's definition is the one Claude is told to use. Both are loaded as context, the agreement draft also providing the schedule format, and a third input is the contract-level data produced by the diligence-issue-extraction skill. That instruction and those three inputs come from material-contract-schedule, a skill in the corporate-legal plugin of Anthropic's claude-for-legal repository.